**Decision guide: should a Claude Code Action v1.0 workflow set `track_progress`?**

*Is progress visibility needed?* Automation mode, meaning a workflow that supplies the `prompt` input, posts no tracking comments by default in v1.0. The reason given is noise reduction. If that suits the workflow, nothing needs adding. If the progress indicators of v0.x agent mode are wanted back, `track_progress: true` forces tag mode with tracking comments.

*What else comes with it?* All PR or issue details, comments and attachments are included automatically, so GitHub context is preserved. A custom prompt still works, because the `prompt` is injected as custom instructions while that context is maintained.

*Which event starts the workflow?* Only eight are supported, and `track_progress: true` causes an error with any other.

| Pull request events | Issue events |
| --- | --- |
| `opened` (new PR created) | `opened` (new issue created) |
| `synchronize` (new commits) | `edited` (title or body modified) |
| `ready_for_review` (draft marked as ready) | `labeled` (label added) |
| `reopened` (closed PR reopened) | `assigned` (assigned to a user) |

*Is it a `labeled` or `assigned` issue event?* With `track_progress` and a `prompt`, two matching rules apply. The label must match the `label_trigger` input, whose default is `claude`. The assignee must match `assignee_trigger`, if one is set. There are three ways to handle the label:

- Keep the default and use the label `claude`.
- Set `label_trigger` to another label in order to use that one.
- Set `label_trigger: ""` in order to filter labels in the workflow's `if:`. The empty value accepts any label when a `prompt` is set.